**When a missing release tag stops a plugin install**

Suppose a Claude Code plugin requires `~2.1.0` of `secrets-vault`, and `secrets-vault` is hosted in its own repository rather than at a relative path inside the marketplace. Claude Code resolves that range against the repository's `secrets-vault--v` git tags. If no tag falls inside the range, there is no fallback to the marketplace's current copy for this kind of dependency, and the installation does not complete. The failure is recognizable by its text, which includes:

```text
Dependency "secrets-vault@your-marketplace" has no git tag satisfying
```